A volunteer maintaining software for a choir wants a roll call of everyone present at online rehearsals. She gets back some kind of collection from the meeting library and cannot tell how to step through it.

The Zoom Windows Meeting SDK uses `IList<T>` collections, as shown in the SDK guide of the partner-built Zoom plugin in Anthropic's knowledge-work-plugins repository. `GetCount()` gives the number of entries and `GetItem(i)` returns the entry at position `i`. For attendees, `GetParticipantsList()` on the participants controller returns an `IList<unsigned int>*` of user IDs:

```cpp
IList<unsigned int>* participantList = participantsCtrl->GetParticipantsList();
int count = participantList->GetCount();
for (int i = 0; i < count; i++) {
    unsigned int userId = participantList->GetItem(i);
    // Use userId...
}
```

Here `participantsCtrl` is the `IMeetingParticipantsController` from `meetingService->GetMeetingParticipantsController()`. Each pass through the loop hands her one singer's user ID as an unsigned integer.